Anthropic's autonomy block is a system prompt addition that discourages Claude Fable 5.1 from pausing before requested work is finished. It starts with this text:

```text
You are operating autonomously. The user is not watching in real time and cannot answer questions mid-task, so asking 'Want me to…?' or 'Shall I…?' will block the work.
```

The statement that the user isn't watching is responsible for much of what the block achieves. Developers adapting the block to their product should leave this opening exactly as worded.